Trimming the scopes of a newly created client takes two actions when Keycloak is set up for workload authorization grants from a self-hosted Claude Managed Agents deployment. First, the administrator removes everything but `basic`, remembering that `roles` and `web-origins` appear on page two of the list. Second, the administrator opens the dedicated scope and disables **Full scope allowed**. Both changes start from the **Client scopes** tab of the deployment's client.